**Q: Our client wants a huge list of names so that the process looks thorough. What does the buyer-list skill in anthropics/financial-services say about list size, and how much say does the seller get?**

A: The buyer-list skill in the Investment Banking plugin favors quality over quantity. In its words, "a focused list of 30-40 well-researched buyers beats a list of 200 names". On the seller's role, the skill tells Claude to always ask whether there are buyers the seller wants included or excluded. The list also keeps changing after the first draft: the skill says to update it as the process progresses, moving buyers between tiers based on feedback.